Kwame, a junior media planner at a travel company, has worked out a budget he likes and saved it through Claude. He now wants the whole team's workspace to use it as the standard plan, and he wonders whether asking Claude is enough.

It is not. Kwame's team uses the Lifesight connector for Claude, which links Claude to their Lifesight marketing measurement workspace. The connector lets Claude save named plans on request, but making a plan the workspace default requires separate human approval inside Lifesight. The connector cannot complete that step on its own.

Its tool list includes `request_plan_promotion` and `get_approval_status`, alongside `save_budget_plan`. Whatever Kwame asks for in Claude, a person still has to approve the change within Lifesight itself before his plan becomes the default.